**I'm sketching an admin screen for our agents in Claude Managed Agents: new, edit, history, remove. Which SDK calls back each button?**

In Python and TypeScript, the beta agent methods are `client.beta.agents.create`, `retrieve`, `update`, `list` and `archive`. Go names them `Agents.New`, `Get`, `Update`, `List` and `Archive` under `client.Beta`. The history view comes from `agents.versions.list`, or `Agents.Versions.List` in Go, which lists an agent's versions.

The remove button needs care, because agents have no delete method. Archiving is the only removal, and it is permanent: the agent becomes read-only, new sessions cannot reference it, and there is no unarchive. Label the button "Archive" rather than "Delete" so that it matches what happens.